**Outlook data stays on the device after a sign-in lapses**

Saved Outlook conversations and writing style data remain in device storage when a session ends without the user's action. They are removed only later, once the user explicitly signs out or someone with a different Claude account opens Claude for Outlook and chooses "Delete and continue". The cases covered by this rule are the three involuntary endings of a Claude account sign-in in Claude for M365: revocation, expiry, and a network failure.